To read a list of RBAC (role-based access control) Roles into a Terraform configuration, use Anthropic's public beta Terraform provider, whose only official source address is `anthropics/anthropic`. The roles come back in a read-only list named `items`, and the data source that supplies that list is `anthropic_rbac_roles`. Running `terraform init` installs the provider from the Terraform Registry.

```hcl
terraform {
  required_providers {
    anthropic = {
      source = "anthropics/anthropic"
    }
  }
}

data "anthropic_rbac_roles" "roles" {}
```